A regional operations head oversees two factories and asks whether their morning numbers and defect lists will land on one page or get mixed together.

The Claude for Manufacturing plugin keeps one dashboard of each kind per site. A plant with two sites has two Operations dashboards and two Quality Registers (the pages that list nonconformance reports). The site appears in every title, `<Site>: Operations Command Center` and `<Site>: Quality Register`, and in every record key: `<site>_<YYYY-MM-DD>` for production days and `<site>_<ncr_ref>` for quality rows, as in `Fairview_2026-08-31` and `Fairview_NCR-2026-0141`. A record never lands in another site's dashboard, so the two factories' histories stay separate. There is no combined multi-site view yet, which means the operations head opens each site's pages individually to compare them.